`bundles()`, reached in the Anthropic Rust SDK as `client.beta().organization().claude_tag().bundles()`, is the beta resource that manages an organization's Claude Tag bundles. Four methods act on the bundles themselves: `create` makes a new bundle, `retrieve` fetches one by its ID, `update` changes one, and `list` returns a page of them. The resource has no `delete` method for a bundle.

```rust
let bundles = client.beta().organization().claude_tag().bundles();
// methods: create, retrieve, update, list
```